**The numbers behind Claude Files API storage**

The Files API holds files that Messages API requests reference by `file_id`. Four numbers bound what it stores and for how long.

| Limit | Value |
|---|---|
| Largest single file | 500 MB |
| Total storage per organization | 1 TB |
| Shortest `expires_in_seconds` | 3,600 (1 hour) |
| Longest `expires_in_seconds` | 7,776,000 (90 days) |

The two size limits are independent. A 700 MB file is too large even for an organization that stores nothing else, and a set of small files may not add up to more than 1 TB.

The two time limits apply to `expires_in_seconds`, the upload parameter that sets an expiry. It takes whole seconds, measured from the moment of upload. Consider a radio station storing show scripts. A week is 604,800 seconds, which is allowed:

```python
import anthropic
from pathlib import Path

client = anthropic.Anthropic()
script = client.files.upload(file=Path("script.pdf"), expires_in_seconds=604800)
```

Thirty minutes (1,800 seconds) falls below the minimum, and 120 days (10,368,000 seconds) exceeds the maximum.

Ninety days caps the expiry setting, not a file's life. A script uploaded without `expires_in_seconds` never expires and persists until someone deletes it. In the Python SDK, using `client.files` with no beta header (version 0.124.0 or later), such a file shows `expires_at` as `None`.

One thing these numbers do not promise is guaranteed deletion, because expiry is not that kind of control. Anyone planning data handling around it should first read "File expiration" at `https://platform.claude.com/docs/en/build-with-claude/files.md`.